**Final PTC call: how many tokens?**

*Looking for a real number from a case where the tools return big payloads.*

The Claude Cookbook's expense example for Programmatic Tool Calling (PTC), published November 24, 2025, gives one. With PTC, Claude writes code that invokes tools in the code execution environment, so bulky results can be filtered before they reach the model's context window. Running `claude-sonnet-4-6`, the final Claude API response used 5,611 input tokens and 205 output tokens, 5,816 in total. The tools behind it were far from small: the mock expense API's `get_expenses` function can return several hundred records per employee, each loaded with metadata such as receipt URLs, approval chains and merchant details. These counts cover that last response alone, not the whole agent run.